Which reason an unmapped agent gets in the Claude Tag gateway sample's authorization log depends on how the config names organizations. Only the control subject and `organization_principals` entries name one; the remaining `principals` entries do not. With both of those absent, all unmapped agents are logged as `unmapped_subject`. A leftover placeholder organization ID in the example's control subject has another effect, which lasts until the Control subject from the **Connect a gateway** dialog is put in its place: the operator's own unmapped agents show up as `organization_not_in_config`.